An orchestration script is a short program that the model writes to coordinate subagents, with branching, loops, and reduce steps. A production harness on the Claude API typically accepts one and executes it inside an isolated interpreter. The Python orchestration mode example is simpler, and its Workflow tool takes only a flat list of subtask strings:

```python
output, is_error = run_workflow(
    self.model, block.input.get("subtasks", [])
)
```

Supporting sandboxed scripts lifts that restriction on the shape of the plan.